**My monitoring watches for failed deployment runs. That would catch someone deleting the agent behind a schedule, wouldn't it?**

It would miss it. When the agent of a Claude Managed Agents scheduled deployment (beta) is archived or deleted, the deployment ends up archived, and neither case records a deployment run, failed or otherwise. The timing differs between the two. Archiving the agent archives the deployment in the same operation. Deleting the agent is noticed later: the next scheduled trigger detects that the agent is missing and archives the deployment then. An archived deployment can't be modified, and its schedule is over. To catch this case, listen for the webhook event that an archived deployment emits.